Omar is a graduate student using Claude Code on a claude.ai Pro plan during thesis season. He has two separate questions each day: how heavily he has worked in the past few hours, and how much of the week's allowance is gone.

The Claude Code status line, a bar that shows the output of a script fed JSON session data on stdin, can answer both. For claude.ai subscribers, the `rate_limits` object in that JSON can contain a rolling `five_hour` window and a weekly `seven_day` window, each with a `used_percentage`. The object appears only for Pro, Max, and Ultra subscribers (or behind a Claude apps gateway with spend limits) and only after the first API response, so Omar's Bash script reads each window in a way that tolerates its absence:

```bash
input=$(cat)
FIVE_H=$(echo "$input" | jq -r '.rate_limits.five_hour.used_percentage // empty')
WEEK=$(echo "$input" | jq -r '.rate_limits.seven_day.used_percentage // empty')
```